Dynamic content filtering, cache bypass and response-inclusion control each arrived with a particular version of Anthropic's web tools on the Claude API. Filtering came with `web_search_20260209` and `web_fetch_20260209`. The option to bypass the cache is a web fetch addition, made in `web_fetch_20260309`. Control over response inclusion is what `web_search_20260318` and `web_fetch_20260318` contribute. An application that needs none of the newer abilities can stay on an earlier version, which remains current; this relationship is called capability-keyed versioning.